Last week Samuel, a claude.ai administrator, marked a code-review add-on as mandatory for everyone. His telemetry now suggests that some developers turned it on themselves, and he can't tell whether his setting took effect.

The attribute to read is `enabled_via` on `claude_code.plugin_loaded`, the OpenTelemetry event that Claude Code logs for each enabled plugin at session start. It reports how the plugin was enabled, with one of these values: `"default-enable"`, `"org-policy"`, `"admin-install"`, `"seed-mount"` or `"user-install"`. A plugin set to required or auto-install in **Organization settings** on claude.ai appears as `"admin-install"`.

The Claude Code version explains his mixed results. Before v2.1.246, Claude Code reported those same plugins as `"user-install"` or `"seed-mount"`. Samuel should treat either value from an older client as ambiguous and rely on `"admin-install"` only for machines running v2.1.246 or later.